A translation agency already has an agent that checks subtitle timing, and now it wants a second one that builds glossaries. The developer is about to duplicate the whole machine setup for the newcomer, expecting to maintain both copies from then on.

In Claude Managed Agents, where Anthropic runs the agent loop, the duplicate isn't needed. The environment config defines the sandbox an agent runs in, and it is reusable across agents. The subtitle checker and the glossary builder each get their own agent config, holding tools, skills, model and system prompt, and both use one environment config.

What they share is the definition. Anthropic provisions a sandboxed container per session, meaning per run, unless the environment is `self_hosted`, where tools execute on the developer's own worker.